Higher rate limits and fewer tiers to keep track of were the two points of an update that Anthropic published for API accounts on June 26, 2026. The update raised Claude API rate limits and left three usage tiers in place. It appeared in the Claude changelog under the title "Higher API rate limits and three simpler usage tiers."